A dashboard that displays Claude Managed Agents agents and sessions on Claude Platform on AWS, without changing them, makes only `GET` calls, and CloudTrail treats those calls as Data events. For the overview screens it requests `GET /v1/agents` and `GET /v1/sessions`, which need the IAM actions `ListAgents` and `ListSessions`. Opening one session through `GET /v1/sessions/{id}` needs `GetSession`. Opening one agent (`GET /v1/agents/{id}`) or its versions (`GET /v1/agents/{id}/versions`) needs `GetAgent`.